Capping replies at under 40 words from a certain turn onward, while a cached system prompt stays unchanged, looks like this with the Anthropic Python SDK for the Claude API:

```python
client.messages.create(model=MODEL_ID, max_tokens=16000, system=[{"type": "text", "text": STABLE_SYSTEM, "cache_control": {"type": "ephemeral"}}], messages=history + [{"role": "user", "content": user_message}, {"role": "system", "content": "Terse mode enabled - keep responses under 40 words."}])
```

Earlier turns come from `history`, the latest user text from `user_message`, and the cached prompt from `STABLE_SYSTEM`. The final entry, placed right after the user turn, is a mid-conversation system message, which works only if `MODEL_ID` is a supporting model.